**Telling Claude when a skill applies and when it does not**

"Not for simple PDF viewing or basic conversions" closes an example in Anthropic's guide "How to create Skills," and it shows how an author marks what a skill is not for. Boundaries like this sit alongside specific capabilities, clear triggers and relevant context, expressed through specific verbs and concrete use cases and written from Claude's point of view. All of this belongs in the field that decides when a skill activates, which the guide considers the most critical part of a SKILL.md file: the description.